**How to download the files a Claude Managed Agents session produced (TypeScript)**

In a cloud sandbox, Claude Managed Agents (beta) treats `/mnt/session/outputs/` as the place for deliverables. The Files API automatically captures whatever the agent writes there, so your application can list and download those files afterwards. Paired with uploads in the other direction, this gives a two-way file bridge: reference data goes in and agent artifacts come out.

**Step 1: check the agent's tools.** The agent can create output files only if its `write` tool or its `bash` tool is enabled.

**Step 2: wait for the turn to complete.** The `session.status_idle` event is your reference point. Output files take roughly 1-3 seconds after that event to be indexed, so an immediate list call may come back empty. Retry once or twice when it does.

**Step 3: list by session and download.**

```ts
for await (const f of client.beta.files.list({
  scope_id: session.id,
  betas: ["managed-agents-2026-04-01"],
})) {
  if (!f.downloadable) continue;
  console.log(f.filename, f.size_bytes);
  const resp = await client.beta.files.download(f.id);
  const text = await resp.text();
}
```

Here `scope_id` narrows the list to one session. Each entry exposes `filename` and `size_bytes`, which are handy for logging, and `id`, which is what you pass to `download`. The response's `text()` method returns the body as a string.

The `downloadable` check matters because the session-scoped list is not limited to outputs. Files that you mounted into the session as inputs show up in it too, and skipping entries whose `downloadable` value is false leaves you with the agent's output files.